# Walkthrough: a planner subagent and an editor subagent

Suppose a Python Agent SDK (`claude-agent-sdk`) application splits a refactor between two subagents, each described by an `AgentDefinition`.

```python
from claude_agent_sdk import AgentDefinition, ClaudeAgentOptions

options = ClaudeAgentOptions(
    permission_mode="default",
    agents={
        "planner": AgentDefinition(
            description="Plans a refactor",
            prompt="Study the code and propose steps.",
            effort="xhigh",
            permissionMode="plan",
        ),
        "editor": AgentDefinition(
            description="Applies small edits",
            prompt="Make the requested edits.",
            effort="low",
            permissionMode="acceptEdits",
        ),
    },
)
```

The top-level `"default"` mode means standard permission behavior. The planner asks for `"plan"`, in which Claude explores and plans, and the editor asks for `"acceptEdits"`, which accepts file edits automatically. Subagent inheritance rules decide when a subagent's `permissionMode` applies. The field name is camelCase, and a snake_case keyword raises a `TypeError`.

Effort guides thinking depth. The planner's `"xhigh"` requests extended reasoning and drops to `"high"` (deep reasoning) if the model lacks support for it. The editor's `"low"` trades thinking for the fastest responses. The remaining named levels are `"medium"` for moderate thinking and `"max"` for maximum effort.

With several agents at work, a permission prompt has to be traced to its origin. The `ToolPermissionContext` given to the `can_use_tool` callback handles this. Its `agent_id` contains the subagent's ID when a subagent made the call and is `None` when the main agent did. Its `tool_use_id`, always populated on delivery to the callback, pins the prompt to one specific tool call.